**Briefing: the IP Author plugin for Claude**

IP Author is a plugin in the Claude marketplace, listed under the description "Patent search and analysis". It gives users two bodies of material to search and analyze: IP Author's global patent corpus, which the listing puts at 183 million publications, and US prosecution data. The patent corpus is global, while the prosecution data is described as US data.

The listing describes four kinds of work that the plugin supports.

1. **Guided workflows.** The plugin runs five of them, covering prior art, freedom to operate, patent landscapes, evidence of use and SEP essentiality.
2. **Application inspection.** A user can look at an application's file wrapper, claims, citations, specification and response arguments.
3. **Examiner comparison.** The plugin lets a user compare examiners.
4. **Research output.** A user can prepare research artifacts that can be downloaded.

One limit applies to all of this work. The listing states: "Results are research support, not legal opinions, and should be reviewed by qualified counsel." A freedom-to-operate result or a downloaded artifact from IP Author is therefore research material for counsel to review, and it does not stand as a legal opinion. The plugin's marketplace page offers an "Add to Claude" link.